**Web fetch: same invalidation rule as web search**

For prompt caching on the Claude API, the web fetch tool behaves like web search when it is toggled. Turning web fetch on invalidates the system and messages caches, and turning it off does the same. Those are the two levels that come after `tools` in the cache's prefix order, `tools` → `system` → `messages`. Web fetch is a server tool, so a separate rule covers its results: in a request that has at least one `cache_control` marker, the API automatically places a 5-minute cache breakpoint on the result before the next iteration of the agentic loop.